Out of habit, the developer of a solar-panel quote writer started the cloud client with an empty builder, chained on a region, and deployed to AWS. The host has working default credentials, yet the Rust service never picks them up.

The starting point is the cause. For cloud platform clients in the Claude API Rust SDK (in beta, under `anthropic::platforms`), `Client::builder()` doesn't look for any credentials. The lookup of default AWS or Google credentials happens in the platform's `Client::from_env()` and `ClientBuilder::from_env()`. Since this service sets a region, the builder form suits it. For Amazon Bedrock, after `cargo add anthropic --features bedrock`:

```rust
let client = anthropic::platforms::bedrock_mantle::ClientBuilder::from_env()
    .region("us-east-1")
    .build()?;
```

This example uses `bedrock_mantle`. A model that is on `bedrock-runtime` only, such as Claude Opus 5.6, needs the `bedrock` module, where the same rule about starting from `from_env()` applies.